**How to add code execution and your files to a Messages API request in Python**

Code execution lets Claude write Python, run it in a container on Anthropic's side, and answer from the printed output. These steps turn the tool on and give it your data.

**1. Declare the tool.** One entry in the tools list is enough. In Python, you can hold the list in a constant:

```python
TOOLS = [{"type": "code_execution_20260120", "name": "code_execution"}]
```

Pass the constant in your request as `tools=TOOLS`.

**2. Check the version.** The digits that end the `type` value are a date, and that date identifies the version of the tool. The entry above uses `code_execution_20260120`. The Tool reference lists the current versions, so copy your `type` value from it.

**3. Upload each file.** Send every file through the Files API. Each upload returns a file ID, which you need for the next step.

**4. Reference each file in your message.** Place the file ID in a `container_upload` block, the message block that gets an uploaded file into the container. Uploading and referencing are two separate steps, and a file needs both.

**5. Repeat for several files.** You can add one `container_upload` block per file, all in the same message that carries your question. A program with 12 CSV files would upload 12 times and add 12 blocks beside its question. The files are then loaded onto the container, where the code that Claude writes can open them.